**Do the trend charts in the earnings-analysis skill all look back over the same window, something like 8-12 quarters?**

They do. Four required charts in the skill's workflow, part of the earnings-reviewer plugin in Anthropic's financial-services repository, each cover the last 8-12 quarters. Quarterly revenue progression is a bar chart that shows beat/miss versus estimates each quarter and highlights the current quarter. Quarterly EPS (earnings per share) progression is also a bar chart, with adjusted and GAAP figures and beat/miss versus estimates. The quarterly margin trend is a line chart of gross, EBIT and net margin. Key operating metrics go in a multi-line chart of whatever is relevant to the company, such as customer count, ARPU (average revenue per user) or units sold.